Claude Cowork and Claude for Microsoft 365 are two products that Anthropic presents to life science teams. Cowork automates routine lab workflows and data processing tasks, handling repetitive work such as data entry and file management. Claude for Microsoft 365 carries context across four applications: a team can refine a clinical study in Word, update trial data in Excel, build research presentations in PowerPoint and coordinate in Outlook.